One turn of a long cached conversation needs Claude to work differently, and the developer wants earlier cache hits to continue. Editing the request's top-level effort is the risky route, since on every Claude model it can miss the cached messages. The Claude API offers two routes that preserve the cached tools, system prompt and messages: writing guidance into the latest user message, or appending per-message effort.